An architect reviewing a warehouse shift-scheduling tool sketches its Claude login on a whiteboard. The arrow from the browser to Claude is labeled with a long list of values: `state`, `nonce`, `scope`, `redirect_uri` and the code challenge. She would prefer that list to travel between servers.

Sign in with Claude (beta) supports this through a pushed authorization request, or PAR. The back end sends the values straight to `auth.claude.com`, at `/v1/oauth/par`, along with its client assertion, a short-lived JWT issued by the app's identity provider. A public client has no assertion and leaves it out. In return comes a `request_uri`, a short-lived reference that is valid for 600 seconds. The browser then carries only the client ID and that `request_uri`.

One exception: when a confidential client's desktop, CLI or mobile app starts the sign-in itself, the values go in the URL, because the app doesn't hold the assertion.